# Building a SigV4-capable client from the environment in Java and Rust

SigV4 is the AWS scheme for signing a request with AWS credentials. For Claude in Amazon Bedrock, which serves the Messages API on the `bedrock-mantle` endpoint, the Anthropic SDK signs this way only through its Bedrock Mantle client. The standard `Anthropic` client aimed at the Bedrock URL is limited to bearer tokens. Python and TypeScript name the dedicated class `AnthropicBedrockMantle`. C# has `AnthropicBedrockMantleClient`, Go has `bedrock.NewMantleClient()`, PHP has `MantleClient` and Ruby has `Anthropic::BedrockMantleClient`.

Java packages the capability as a backend, `com.anthropic.bedrock.backends.BedrockMantleBackend`, which plugs into the usual builder:

```java
AnthropicClient client = AnthropicOkHttpClient.builder()
    .backend(BedrockMantleBackend.fromEnv())
    .build();

Message message = client.messages().create(
    MessageCreateParams.builder()
        .model("anthropic.claude-opus-5-5")
        .maxTokens(1024)
        .addUserMessage("Name three sorting algorithms.")
        .build()
);
```

No region appears in this code because `fromEnv()` uses the default AWS Region provider chain. The Java SDK reads the environment only when that method is called.

Rust's SigV4-capable type is `bedrock_mantle::Client`. The example below starts from the environment and then states the region:

```rust
use anthropic::{
    platforms::bedrock_mantle,
    types::messages::{MessageCreateParams, MessageParam},
};

let client = bedrock_mantle::ClientBuilder::from_env()
    .region("us-east-1")
    .build()?;

let question = MessageParam::user("Name three sorting algorithms.");
let params = MessageCreateParams::new("anthropic.claude-opus-5-5", [question], 1024);
let message = client.messages().create(params).await?;
println!("{}", message.text());
```

Both programs ask Claude Opus 5.5 the same question with a limit of 1024 tokens. Java adds the user turn inside the builder with `addUserMessage`, while Rust creates it first with `MessageParam::user` and awaits the call.